**Feeding a status bar with session progress**

Jonas wants the bar at the bottom of his terminal to show how many Claude Code jobs are waiting on him. His prototype searches through files in his home directory, and he doubts that it will keep working.

The supported way to read session state from outside Claude Code is `claude agents --json`, the JSON output of agent view (research preview). It suits a status bar, a scheduler, or another Claude session that supervises background work. Jonas should poll it with `--all`, because that form keeps listing sessions whose process has exited, and then read each entry's `state`, `status` and `waitingFor`.

```bash
claude agents --json --all | jq '.[] | {id, state, status, waitingFor}'
```

`state` belongs to background sessions, `status` appears while the process is alive, and `waitingFor` appears when `status` is `waiting`.